# Code review: a plugin status report for a publishing pipeline

**Context.** A Claude Enterprise team uploads plugins through the Plugins API. A pull request adds a Python SDK step that prints the state of each plugin afterward, reusing the pipeline's key, which carries only `write:plugins`.

```python
client = anthropic.Anthropic()

plugins = client.organization.plugins.list(owner_type="organization", limit=20)

for plugin in plugins:
    print(f"{plugin.name} is live at {plugin.latest_version_id}")
```

**Comment 1, blocking: the key cannot make this call.** Listing is a `GET`, and `write:plugins` grants no reads. What it does grant is the `POST` and `DELETE` side of the API: creating plugins and versions, changing which version is served, deleting plugins, setting and removing installation settings, setting a marketplace's default, and marketplace validation. Because one key can hold multiple scopes, the pipeline should use a key with both `write:plugins` and `read:plugins`.

**Comment 2, blocking: the wrong field is labeled live.** The newest stored version is what `latest_version_id` reports, and it is not always the one members get. That is `served_version_id`. For a plugin pinned to an earlier version, `served_version_pinned` is `true` and the IDs differ, so this report would announce a version that is stored but not served. Suggested change:

```python
for plugin in plugins:
    print(
        f"{plugin.name}: served={plugin.served_version_id} "
        f"latest={plugin.latest_version_id} pinned={plugin.served_version_pinned}"
    )
```

**Comment 3, no change needed: pagination.** A reviewer worried that only 20 plugins would print. The `for` loop fetches additional pages automatically, and `limit` is only the page size. The call with `owner_type="organization"` returns the plugins in the organization's own marketplaces, with the newest first.